**The GitHub token is optional when mounting a repo in Claude Managed Agents, so I figure I can skip it and everything still works. What actually breaks?**

That depends on the repository's visibility. In Claude Managed Agents (beta), leaving `authorization_token` off a `github_repository` resource has these results:

- **Private repository:** the clone fails. The failure comes after the session has been created, so a successful create call doesn't tell you the code arrived.
- **Public repository:** the clone succeeds, and the agent is able to commit within its own clone. Running `git push` fails.

Skipping the token therefore suits reading a public project or making local commits. Supply one whenever the repository is private or the agent has to push its work.